For a long time, Kwame's software company has let its Entra ID groups decide which role each employee gets in Claude. He has now built tailored permission sets for engineering and wants that team moved onto them without editing people one by one.

Because his Claude Enterprise organization already enabled group mappings, which assign roles from identity provider (IdP) groups, he migrates through them:

1. Go to Organization settings > Organization and access.
2. In the role mappings section, assign the IdP groups that custom roles should govern to the "Custom" role.
3. Save the changes.

Members of those IdP groups move to "Custom" on the next sync rather than at the moment of saving. Kwame should finish his roles and groups first, since members migrated early lose access to all governed features. Organizations that haven't enabled group mappings should use the bulk assignment tool instead.